Turning Model Context Protocol (MCP) tools, prompt messages and resources into forms the Claude API accepts takes one import statement in Python. After installing the Anthropic SDK's `mcp` extra on Python 3.10 or later, all four client-side MCP helpers can be pulled from the module `anthropic.lib.tools.mcp`:

```python
from anthropic.lib.tools.mcp import async_mcp_tool, mcp_message, mcp_resource_to_content, mcp_resource_to_file
```